**What happens if CI uploads while another version is waiting on its scan?**

*An admin saved a plugin version in claude.ai minutes before my job runs. Claude Enterprise, content scanning on.*

If your Plugins API upload becomes the served version, it cancels the wait. A waiting version is one that is stored and held back until its content scan completes with `pass` or `warn`, at which point it is normally served automatically. After the cancellation, the admin's version is served only if someone chooses it.

To check that version's scan, don't rely on the plugin object, whose `content_scan` describes only the served version. Read the waiting version directly, which is normally the newest one before your upload:

```
GET /v1/organizations/plugins/{plugin_id}/versions/{version}
```